**Points and bounding boxes: which image the pixels belong to**

Points and bounding boxes from Claude vision are given in absolute pixel coordinates, measured on the image Claude processes once any resizing is done. Claude Haiku 4.5, a standard-tier model, downsizes a 1920x1080 px picture to 1456x819 px, and its coordinates describe that smaller version. Resizing the picture beforehand, or rescaling the returned numbers, aligns them with the original. For coordinate workflows, `"oversized_image": "error"` on the image block, set through its `transformations` field, makes the API reject an oversized image instead of resizing it.